on-call is a skill in the Rootly plugin for Claude with three functions. It looks up Rootly on-call coverage and personal shifts, it prepares shift handoffs, and it recommends coverage changes. Those recommendations use schedule, workload, expertise, and explicit availability. The plugin's /cover slash command is an alias for the on-call skill.